Once an import of memories from another AI provider into Claude has finished, the refreshed memory shows up shortly afterward. A quick way to check the result is a new chat that opens with "I updated my memory. What did you learn about me?" There's no need to type that prompt, because clicking the "See what Claude learned about you" button begins the conversation with it.